**Atlassian Teamwork Graph CLI: What It Is and What It Connects**

Atlassian Teamwork Graph CLI is a plugin in the Claude marketplace, listed under the identifier `atlassian-twg-cli`. CLI stands for command-line interface. Atlassian describes the tool as its "agent-first interface to your entire work context" and says it was purpose-built for coding agents like Claude Code, running in the terminal or on the desktop.

The work context it reaches falls into two groups. The first is Atlassian's own software. According to the marketplace listing, the plugin connects Claude Code to Jira issues, Confluence pages, Bitbucket pull requests (PRs), Jira Service Management, Trello, Loom, Goals, and 15+ Atlassian products. The second group lies outside Atlassian and consists of the third-party data sources that a user has connected. Google Drive, Slack, GitHub, and Salesforce are the examples given.

Underneath both groups is Atlassian's context graph, which powers the plugin. The graph is a map of four kinds of things across a user's tools: people, content, activities, and relationships. It builds this map in a permission-aware way. The listing draws a practical consequence from this design: an agent can both query and act across the whole organization from the terminal.